Volunteer referees in a youth football league type free-form match reports, tens of thousands each weekend. An app turns them into structured goal lists, and code confirms that the goals add up to the final score. The developer has to pick a model.

High-volume work with checkable outputs is the situation in which to try Claude Haiku 5.5 first. Of the newest models Anthropic measured, it is the lowest in cost and capability. The order upward is Claude Haiku 5.5, Claude Sonnet 5.5, Claude Opus 5.5, and Claude Fable 5.2, the frontier model.

The score check shows whether the least expensive model is good enough. The developer runs a sample of reports, counts how many pass, and compares models on cost per completed report. If quality falls short and effort was not lowered, Claude Sonnet 5.5 at its default effort is the next try.